**Q: We've been registering customers with Claude's User Profiles API for a while and I've lost track of what's in there. How can I see all of them, and how do I look at just one?**

Two read endpoints cover this:

```
GET /v1/user_profiles
GET /v1/user_profiles/{user_profile_id}
```

The first is List User Profiles. It lists the user profiles in your organization, and by default the newest come first. The second is Get User Profile, which takes a profile's ID in the path and retrieves that one profile so you can check the details stored for it. Use the list to survey the end customers you have registered, and the get call when you already know which ID you want.